`claude-opus-4-7`, the ID for Claude Opus 4.7, had its fast mode deprecated on June 25, 2026. Fast mode was requested on the Claude API with `speed: "fast"`. Removal was scheduled for July 24, 2026, and after it any request combining that model with that setting would return an error. The stated migration path was fast mode for Claude Opus 4.8.